**A reviewer for a Python project**

Beatriz, a backend developer who works in Python, wants her Claude Agent SDK script to pass security reviews to a dedicated specialist with its own instructions and a narrow set of tools.

That specialist is a subagent, a separate agent instance that the main agent spawns. In the Python SDK she imports `query`, `ClaudeAgentOptions` and `AgentDefinition` from `claude_agent_sdk`. The `agents` option takes a dict whose keys are subagent names and whose values are `AgentDefinition` objects.

```python
import asyncio
from claude_agent_sdk import query, ClaudeAgentOptions, AgentDefinition


async def main():
    async for message in query(
        prompt="Review the authentication module for security issues",
        options=ClaudeAgentOptions(
            allowed_tools=["Read", "Grep", "Glob", "Agent"],
            agents={
                "code-reviewer": AgentDefinition(
                    description="Expert code review specialist. Use for security reviews.",
                    prompt="You are a code review specialist.",
                    tools=["Read", "Grep", "Glob"],
                    model="sonnet",
                ),
            },
        ),
    ):
        if hasattr(message, "result"):
            print(message.result)


asyncio.run(main())
```

Here `code-reviewer` has read-only tools, and `model="sonnet"` overrides the default model for it.